**Following each case's score across rounds**

To see at a glance how every eval case for a Claude-powered app has moved during hill-climbing (`/claude-api hillclimb`: change the app, rerun a fixed eval, repeat), read the table that puts cases in rows and rounds in columns. A cell gives the mean primary-metric score for that case in that round. No runner code is needed to produce it, because both the full and the lite report builder compute it the same way from `results.jsonl`, which keeps it consistent with the recorded data. The table is saved as `trajectory/scores.tsv`.